**The Request more button for a Claude apps gateway**

**Request more** lets a Claude apps gateway user ask for a higher spend limit from inside Claude Desktop 20.10192.0 or later. It's for a user who is at or near their own weekly or monthly spend limit. The button appears only when all of these hold: the gateway's version supports such requests, the gateway's configuration sets `admin_groups` and doesn't set `blocked_message`, and the user isn't a member of `admin_groups`.